**One of our teams wants to start on a different Claude model than the rest of the company. Possible on Enterprise?**

It is. A Claude Enterprise organization can set a default model, the model that new conversations start on, at two levels. The organization default covers every member. A custom role default covers the members assigned to that role, and for those members it takes precedence over the organization default.

For your case, you could leave most of the organization on Anthropic's recommended default and set a specific model as the default on the custom role that team is assigned to. Their new conversations will start on the role's model, while everyone else follows the organization setting.